While updating his Model Context Protocol (MCP) client to protocol version `2026-07-28`, a developer announces on the first request that the client can run model generations for servers, and leaves the announcement off later requests. He wonders whether saying it once is enough.

It is not. This ability is Sampling, and in version `2026-07-28` a client that supports it MUST declare the `sampling` capability in `_meta.io.modelcontextprotocol/clientCapabilities` on each request. Basic sampling is declared with an empty object:

```json
{
  "_meta": {
    "io.modelcontextprotocol/clientCapabilities": {
      "sampling": {}
    }
  }
}
```

The fix is to attach this `_meta` block to every outgoing request instead of only the first. The same protocol version deprecates Sampling: new implementations SHOULD NOT adopt it, and existing ones SHOULD migrate to integrating directly with LLM provider APIs.